Live output in a Python command-line tool means writing each fragment of Claude's text to the screen as it arrives. This example sends "Hello" to `claude-opus-5-6` through the Messages API with a 1024-token limit and prints the fragments with no newline between them:

```python
client = anthropic.Anthropic()

with client.messages.stream(
    model="claude-opus-5-6",
    max_tokens=1024,
    messages=[{"role": "user", "content": "Hello"}],
) as stream:
    for text in stream.text_stream:
        print(text, end="", flush=True)
```

In the Anthropic Python SDK, the source of those fragments is `stream.text_stream`.